Why would a request to the Claude API leave no span behind when the OpenTelemetry destination is enabled, healthy, and covering the right workspace? One cause lies in the request itself. The API skips span emission for any request that arrives marked as not sampled. That mark is the sampled flag in the W3C `traceparent` header, so look at the value your client sends there.